A help-desk technician named Tobias is drafting a first-day guide for a logistics company's dispatchers. He wants to describe what happens when they log in to their new Claude app with their work Google account, so that nobody is surprised when a second window appears.

The company runs Claude Desktop on 3P with Google Cloud's Agent Platform (formerly Vertex AI) and uses in-app Google sign-in, enabled by setting both `inferenceVertexOAuthClientId` and `inferenceVertexOAuthClientSecret`. At first launch the app displays the **Sign in with Google Cloud** page. Clicking its button opens the system browser, which runs a standard Google consent flow. Meanwhile Claude Desktop listens on a loopback address, an address on the user's own machine, for the redirect that comes back from the browser. Tobias can therefore tell dispatchers to expect the browser to open and to complete Google's consent steps there.